Kenji is porting an internal meeting-notes tool from one Claude Agent SDK style to the other and needs to know how his main loop changes. His current TypeScript code loops directly over the function that takes the prompt.

That loop is the V1 pattern of the Claude Agent SDK:

```typescript
for await (msg of query({prompt}))
```

The V2 Session API, whose functions are named `unstable_v2_*`, turns this single line into two steps. Kenji first awaits `session.send()` with the input, then loops over `session.stream()`:

```typescript
await using session = unstable_v2_createSession({ model: 'sonnet' });
await session.send('Hello!');
for await (const msg of session.stream()) { /* ... */ }
```

The prompt no longer goes into the function being iterated. It goes to `send()`, and the `for await` loop runs over `stream()` on the session object instead of over `query()`.